A knitting-pattern assistant's Python test repeats its system prompt by hand in four calls, and it stores only Claude's text in the history. Both habits undermine a check that reasoning survives Claude API compaction (beta): `system` must not change, and thinking blocks must be sent back.

Define the settings once and pass them to every `client.beta.messages.create` call, the compaction request included. Append each reply's whole `content`:

```python
import anthropic
from anthropic.types.beta import BetaMessageParam, BetaThinkingConfigParam

client = anthropic.Anthropic()
MODEL = "claude-fable-5-1"
BETAS = ["compact-2026-09-04", "thinking-binding-controls-2026-08-01"]
SYSTEM = "You help plan knitting projects."
THINKING: BetaThinkingConfigParam = {
    "type": "adaptive",
    "block_binding": {"prefix_mismatch_behavior": "error"},
}
history: list[BetaMessageParam] = [
    {"role": "user", "content": "How many skeins does a scarf need?"}
]
response = client.beta.messages.create(
    model=MODEL, max_tokens=8192, system=SYSTEM,
    betas=BETAS, thinking=THINKING, messages=history,
)
history.append({"role": "assistant", "content": response.content})
```

Claude Fable 5.1 checks returned thinking against the conversation, and `"error"` turns a mismatch into a 400.